**An empty POST that unpauses a Managed Agents deployment**

No JSON payload is needed to unpause a Managed Agents deployment (a configured instance of an agent) from a terminal. With the deployment's ID in `$DEPLOYMENT_ID` and an API key in `$ANTHROPIC_API_KEY`, this bodiless request does it:

```bash
curl https://api.anthropic.com/v1/deployments/$DEPLOYMENT_ID/unpause \
    -X POST \
    -H 'Content-Length: 0' \
    -H 'anthropic-version: 2026-10-21' \
    -H 'anthropic-beta: managed-agents-2026-04-01' \
    -H "Authorization: Bearer $ANTHROPIC_API_KEY"
```

The command reaches the Claude API's beta endpoint named Unpause Deployment.